**The user types something while I'm sitting on an unanswered `wait` call. What now?**

Stop holding it. With async tools in the Claude API, on supporting models, send one message containing the wait call's answer, any late results (output from earlier async calls), and the user's text last. If a call remains running, Anthropic recommends extending the answer's `content` with a space followed by this:

```text
If a message from the user follows that you have not answered and it needs a tool call, make that call now. Otherwise write your reply in a response with no call, even if you can only say that the work is still running. Do not call wait in that response.
```